The output of a tool call that an MCP (Model Context Protocol) server ran as an asynchronous task arrives through the same polling method the client was already using. SEP-2663, the Tasks Extension proposal created 2026-04-27 and preserved as a Final record of the accepted design, has the server store the final `CallToolResult` when the work ends and include it in the next `tasks/get` reply:

```json
"result": {
  "content": [{ "type": "text", "text": "Hello, Luca!" }],
  "isError": false
}
```

This `result` field sits inside the task object, whose status is then `"completed"`.